# Where does the data live? Questions about Anthropic TypeScript SDK results

**While a reply is streaming, how do I see the message so far?**
A `MessageStream`, returned by `anthropic.messages.stream()`, exposes `.currentMessage`. It gives the current state of the message being accumulated, or `undefined` if there is no such message.

**Can a handler get the same kind of view?**
Yes. The second argument to a `streamEvent` handler is a snapshot, a `Message` progressively built up over events. The event fires when a stream event is received from the API and not when the object isn't streaming. For an event type that the installed SDK version doesn't know, the event is passed through as received and the snapshot is unchanged.

**Where is the whole conversation?**
The `.messages` field is an array of all messages in the conversation, and it is mutable.

**How do I reach the abort mechanism directly?**
The `.controller` field holds the runner's underlying `AbortController`. Calling `.controller.abort()` is equivalent to calling `.abort()` on the stream.

**Once streaming finishes, what do I await?**
Use `.finalMessage()` for the last message received from the API, noting that it throws if no such message exists. Use `.finalText()` for that message's text, or `.done()` for an empty promise that marks completion.

**Where does structured JSON end up?**
It ends up in `parsed_output`. After `client.messages.parse()` is called with a model such as `claude-sonnet-5-6` and `output_config: { format: zodOutputFormat(NumbersResponse) }`, where `NumbersResponse` is `z.object({ primes: z.array(z.number()) })`, the array is at `message.parsed_output?.primes`. Import `zodOutputFormat` from `@anthropic-ai/sdk/helpers/zod` and `z` from `zod/v4`.